**I use Cursor rather than Claude Code, and I'd like my assistant to reach our Slack. Where do I click to set that up?**

The Slack plugin's README in Anthropic's knowledge-work-plugins repository gives two routes for adding the Slack MCP server to Cursor. One is its Add to Cursor button. The other is manual: open Cursor → Settings → Cursor Settings (`Cmd+,` on macOS, `Ctrl+,` on Windows/Linux), click the MCP tab, and add this configuration:

```json
{
  "mcpServers": {
    "slack": {
      "url": "https://mcp.slack.com/mcp",
      "auth": {
        "CLIENT_ID": "3660753192626.8903469228982"
      }
    }
  }
}
```

Save it, and a connect button appears. Click that button to authenticate into your Slack workspace, whose admin must have approved MCP integration.